One pairing of settings returns a 400 from the Claude Messages API no matter which Claude model is targeted, and the `thinking-binding-controls-2026-08-01` beta header does not rescue it. An application that turns thinking off for certain calls hits this error if a shared request builder still adds the preserved-thinking control, which governs replayed `thinking` blocks whose history was edited. The rejected pair is the `block_binding` object sent with thinking type `"disabled"`.